A paralegal at an online retailer has been asked to install a legal review tool before lunch and wants to know what the first questions will be, and whether a wrong answer will lock the team out of features.

In the product-legal plugin from Anthropic's anthropics/claude-for-legal repository, the setup conversation is the cold-start-interview skill. Its Part 0, titled "Who's using this, and what's connected," asks two quick questions before any product-legal specifics. The first asks who will use the plugin day to day. The second covers which integrations, such as a launch tracker, document storage or Slack, are connected. According to the skill, these answers "shape how the plugin works, not what it can do." The paralegal's choices therefore change things like output framing and manual fallbacks, while the features themselves stay available.